# Test-report review: "no errors, so preserved thinking is fine"

A team submitted this sign-off for a Claude harness that replays `thinking` blocks on Bedrock, using `claude-opus-5-5` with a fallback model:

> 1. `prefix_mismatch_behavior` unset; 200 test conversations; zero 400s. Pass.
> 2. 14 `model_binding_mismatch` entries after fallback. Open bug.
> 3. Production will use a newly created account. No retest needed.

**Line 1: rejected.** The prefix check tests whether the history before each thinking block is unchanged, and `prefix_mismatch_behavior` sets the response to a mismatch. With the field unset, a request might or might not get the 400 on any model except Claude Opus 5.6, Claude Sonnet 5.6, Claude Fable 5.2, Claude Mythos 5.2 and Claude Mythos 5.1. Claude Opus 5.5 is not among those five, so a clean run promises nothing about later requests. If the harness edits history, 400s can start later. Either remove the edits or set the field explicitly.

**Line 2: close it.** `model_binding_mismatch` belongs to the separate model check, which drops blocks that the current model cannot read. After a switch these entries are expected, and they are unbilled. The report should have counted `prefix_binding_mismatch`, the only entry that counts as a harness finding.

**Line 3: rejected.** Results do not carry over to a new organization or cloud account. On Bedrock and Vertex, for models other than those five, the unset-field 400 applies to accounts and projects that first used Claude there on or after August 31, 2026; those that began earlier might or might not see it. If the test account predates that day and the production account does not, production falls under the 400 even though testing stayed quiet.